**Worked example: reading the protocol metadata after Step 4**

Suppose Claude has followed Step 4 of the clinical-trial-protocol skill (Anthropic's anthropics/healthcare repository) for a device trial. It was told to create `waypoints/04_protocol_operations.md` with Sections 8-11 only, to base Section 9 on the sample size calculation results, and to confirm the file's creation. It then updates `waypoints/02_protocol_metadata.json`. This excerpt comes from the skill's example:

```json
{
  "enrollment_target": "[from sample size calculation: adjusted_n_total]",
  "regulatory_pathway": "[IDE or IND]",
  "protocol_status": "sections_complete",
  "waypoint_files": {
    "foundation": "02_protocol_foundation.md",
    "intervention": "03_protocol_intervention.md",
    "operations": "04_protocol_operations.md"
  },
  "step_4_status": "completed",
  "sections_completed": [1, 2, 3, 4, 5, 6, 7, 8, 9, 10, 11, 12]
}
```

The `enrollment_target` takes the `adjusted_n_total` value produced by the sample size calculation. The `regulatory_pathway` is either IDE (Investigational Device Exemption) or IND (Investigational New Drug), so this device trial records IDE.

Step 4's update sets `step_4_status` to "completed" and adds sections 9, 10, 11 and 12 to `sections_completed`. It sets `protocol_status` to "sections_complete", which signals that final concatenation is pending, because Step 5 of the skill does that job. The added `waypoint_files` object names the foundation, intervention and operations files.

Claude also updates the `notes` array. The example's notes begin with "DRAFT for planning purposes" and end with "Requires biostatistician review", "Requires clinical expert review", "Requires IRB approval" and "Requires FDA feedback". A completed Step 4 therefore still leaves a draft protocol.